**My supervisor assumes SciSpace for Claude is only for medical researchers running systematic reviews. I'm writing a grant proposal. Is she right that it isn't meant for me?**

She is mistaken, going by the SciSpace listing in the Claude marketplace. Systematic reviews and meta-analyses are among the uses it names, along with literature reviews, but it also says SciSpace is built for background research for a thesis, dissertation or grant proposal. One more stated use is checking what the evidence says on a clinical or scientific question. The audience is wider than medicine too: the listing describes the plugin as useful for students, academics, clinicians and R&D teams. Background research for your grant proposal is therefore one of the jobs that SciSpace explicitly lists.